Checking whether Claude is on in a Slack channel requires reading settings, and that read can fail during a removal request to the Claude Tag API (beta, Claude Enterprise organizations only). The channel then stays set up, and the remedy is to repeat the request. Plugins, skills, and channel managers on the channel never stop a removal, so they aren't the cause. The status code that signals this unreadable-settings case is `503`.